The owner of a payments service has alerts that catch sudden spikes but miss a failure rate that creeps upward for weeks. He wonders whether a model should watch the graphs. Anthropic's AI-native SDLC playbook says no: in its "closing the loop" play, detection stays entirely deterministic, with no model involved, and Claude is invoked only once a control band is breached.

The service owner or platform engineer picks one metric with a stable rolling baseline, such as CI test failure rate, post-deploy 5xx rate or PR cycle time. They then write a detection script, typically mean and standard deviation over a rolling window, with Western Electric or similar rules so the bands catch slow drift as well as spikes. The script is version controlled and unit tested. The playbook's example config begins:

```yaml
metric: ci_test_failure_rate
baseline: rolling_30d
rules: western_electric
```